**The /execute-plan command in Superpowers**

`/execute-plan` is a slash command in the Superpowers plugin for Claude Code, where slash commands are the way skills are invoked.

```
/execute-plan
```

According to the plugin's Claude marketplace listing, the command runs batched implementation plans with review checkpoints. The listing gives it as a usage example together with `/brainstorming`, which explores requirements and design before implementation.